A platform engineer named Yusuf has automation that reassigns roles in his company's Claude API Workspaces. One run stops with HTTP 403. His alert text says only "forbidden", which leaves the team guessing about which failure they hit.

The automation relies on Update Workspace Member, the Claude API's beta organization endpoint for changing a User's workspace role. This endpoint has a specific error with HTTP status 403: the response body sets `error.details.error_code` to `sandbox_egress_restricted`. Yusuf updates his handler so that, on a 403, it reads `error.details.error_code` and includes the value in the alert. When the value is `sandbox_egress_restricted`, the alert names it exactly. Update Workspace Member can also return the general HTTP errors that any method can return, so the handler keeps a default case for responses that do not match this code.